**Q: Building a dashboard. Which special events do I watch for an MCP Task, and is the wait free?**

There are no special events, and runtime accrues during the wait. In Claude Managed Agents (beta), an MCP Task is a long-running MCP call in a session with async tools, and it has the same events as any other MCP tool call. Its `agent.mcp_tool_result` event arrives when the call ends.

The thread stays `running` for as long as the task runs, which is why runtime keeps accruing. The agent also can't see the progress of a running MCP Task, even if the MCP server reports it, so don't count on the agent to describe how far along the job is.